**1024 tokens: the smallest manual thinking budget for Claude**

1024 tokens is the lowest reasoning allowance that can be set on Claude models that use manual extended thinking, which include the Claude 4.5 models (Claude Haiku 4.5, Claude Sonnet 4.5, Claude Opus 4.5) and earlier ones. A complex problem might call for a larger number, and running evaluations on the use case is the way to find it. The allowance is passed as `budget_tokens`, shown here at its minimum in Python for Amazon Bedrock:

```python
thinking_budget = 1024
additional_model_fields["thinking"] = {
    "type": "enabled",
    "budget_tokens": thinking_budget
}
```